Some Windows networks in a Claude for Government deployment have no route to `downloads.claude.ai`, the host from which a standard Claude Desktop installation fetches certain components. Devices on those networks need a package that already carries the components. That package is the offline installer, which administrators deploy wherever the host is out of reach.